# Decision guide: choosing a value for `mcpScheduledTaskApprovalLifetimeDays`

In Claude Desktop on 3P (2.7032.0 or later), this managed-configuration key controls two approvals that users give scheduled tasks: the standing approval for an MCP tool with no `toolPolicy` entry, and, in the Claude tab, the approval to delete files in a folder.

| Value | MCP tool approval | Approval to delete files |
| - | - | - |
| Unset or empty (default) | Never expires; offered and used only while `mcpPersistentAlwaysAllowEnabled` is `true` | Lasts 30 days; not offered or used while `mcpPersistentAlwaysAllowEnabled` is `false` |
| `1` to `3650` | Lasts that many days; offered even while `mcpPersistentAlwaysAllowEnabled` is `false` | Lasts that many days |
| `0` | Not offered; stored approvals unused | Not offered; stored approvals unused |

A value that isn't a whole number from `0` to `3650` behaves as `0`.

Choose a day count for approvals that users must renew, and `0` to withdraw both approvals. Some goals need a different control:

- **Folder access, browser, and other built-in tool approvals** never expire.
- **Account-wide Always allow and Allow for all tasks grants** in the Claude tab never expire either; `mcpPersistentAlwaysAllowEnabled` is the key that affects them. While the lifetime key is set, though, scheduled runs skip an **Allow for all tasks** approval for a plugin's own server or for a write tool of the built-in Microsoft 365 connector.
- **Allow rules in Claude Code's own settings files** keep allowing a tool in Code sessions until someone removes them, even at `0` or with `mcpPersistentAlwaysAllowEnabled` at `false`. For a scheduled task, look in the project's `.claude/settings.local.json`. The built-in Microsoft 365 connector's write tools are the exception: such a rule is ignored while `mcpPersistentAlwaysAllowEnabled` is `false`, and in a scheduled task's run in the Code tab.